A product gains new features, customer needs move, and tickets start arriving in more languages. With traditional machine learning, changing an established classifier means laborious, data-heavy work, and each added language typically needs its own model or extensive translation. Both pressures point to Claude for ticket classification: revised or new classes need no extensive relabeling of training data, and its multilingual capabilities cover various languages without separate models or extensive translation.